`inferenceAnthropicAwsRegion`, `inferenceAnthropicAwsWorkspaceId` and `inferenceAnthropicAwsApiKey` are Connection keys in Claude Desktop on 3P (third-party). The app names them "Workspace region", "Workspace ID" and "AWS API key" respectively. They are separate keys from the `inferenceBedrock*` family, such as `inferenceBedrockRegion`. The region and workspace ID keys also work with the Admin Console, while `inferenceAnthropicAwsApiKey` has no Admin Console badge.